**Generated names with dots and spaces**

An engineer working on a warehouse management system generates tool definitions automatically from existing code. The generator copies method paths such as `inventory.stock.count` and menu labels such as `Move Pallet`. He wants to know whether these can be sent to Claude unchanged.

They cannot. In the Claude API, the `name` of a user-defined tool (a function described in the request's `tools` parameter) must match this regex:

```text
^[a-zA-Z0-9_-]{1,128}$
```

The pattern permits letters in either case, digits, underscores and hyphens, with a length from 1 to 128 characters. Dots and spaces fall outside it, and so does an empty name. He changes the generator to emit `inventory_stock_count` and `move-pallet`, both of which match. He also adds a check that tests every generated name against the regex before a request is built.